**`poll_status` on a federation issuer**

`poll_status` gives the live state of Anthropic's JWKS (JSON Web Key Set) polling for an issuer in the `anthropic_federation_issuers` data source of the Anthropic Terraform provider. It is populated on both single-issuer retrieval and list responses, including for archived issuers. It is typically null in three situations: for inline-key issuers, which have no polling, when poll status is temporarily unavailable, and when polling has not started yet.